Setting `logging.errors` to `true` adds the error messages of `4xx` and `5xx` responses to the log of a self-hosted Claude Managed Agents server. Its default is `false`, and its environment variable is `CMA_LOGGING__ERRORS`. Before you enable it, consider that a message can quote a value that the client sent, and that value is then written to the log.

```yaml
logging:
  errors: true
```